An MCP Server Card, the static pre-connection metadata document for a Model Context Protocol (MCP) server, overlaps with the live `server/discover` RPC in identity, endpoint and protocol-version metadata. SEP-2127, a proposal created on 2026-01-21, states that the two SHOULD remain aligned. It also sets the rule for conflicts: if the card and the RPC disagree, clients SHOULD prefer the live `server/discover` values.